The display setting for progress updates, `thinking.display` set to `"updates"`, exists only on the Claude Messages API, where it is in beta. Progress updates are the notes that Claude writes between tool calls. Managed Agents does not offer the setting, because an agent has no `thinking` field and therefore no place for a display value. Developers who build on Managed Agents track what an agent is doing through session events.